**I've integrated the Claude API before and assumed `anthropic-version` was mandatory on every call. Is it required when I fetch an RBAC role's permissions, and what value should I send?**

On the List RBAC Role Permissions endpoint, `anthropic-version` is an optional string header. Anthropic's example request does include it, with the value `2026-10-21`:

```bash
curl https://api.anthropic.com/v1/organizations/rbac_roles/$RBAC_ROLE_ID/permissions \
    -H 'anthropic-version: 2026-10-21' \
    -H "Authorization: Bearer $ANTHROPIC_API_KEY"
```

To match that example, send `anthropic-version: 2026-10-21`. The call lists what a role-based access control (RBAC) role grants, and it works only for Claude Enterprise organizations, since the RBAC Roles API is limited to them.